Anthropic's article "Don't let infrastructure slow down your agent build" states that evals, the scored test runs used to measure an agent, need maintenance in order to give a high-quality signal. It names two tasks. When the business process changes, teams should refresh the test cases along with the frozen copy, meaning the snapshot of business data that the evals are built from. Experts should also check regularly that the graders, which score each result, still score in the correct way.